**Stop: ending a Claude Desktop task for good**

Stop is the control that permanently ends a task in Claude Desktop. It became the step to take after v19.39161.1 (2026-12-17), which changed how interrupted work on the user's computer is handled. Tasks and scheduled runs that a quit, an update or a crash had cut off within the last 24 hours were made to continue, either when Claude started again or when the user opened them.